Exporting organization data is a Claude Enterprise capability that produces a bulk export of the organization's data. It is one of the governance and compliance tools available to an Enterprise organization, next to audit logs, Custom Data Retention Controls, and the Compliance API. The bulk export is intended for three purposes, which are compliance, migration, and backup.